**Why Zoom sample code says "virtual-assistant" and "liveSDK"**

A developer reading Zoom's sample repo may come across "virtual-assistant", "liveSDK" or `ZMLiveSDKWebviewController` and find that these do not match the current product name. The partner-built Zoom plugin for Claude, kept in anthropics/knowledge-work-plugins, explains the mismatch in its virtual-agent skill: all three are legacy terms that the samples still include. The name used by current docs and product naming is Virtual Agent.